`src/internal/node.ts` is the route that `CLAUDE.md` in the anthropic-sdk-typescript repository prescribes when SDK-internal code can't avoid referencing a Node-only module. The reference uses a lazy import, and the module is shimmed in the package.json `browser` field. The shim is a `<name>.browser.ts` file with the same exports, which throw when used. This is the fallback. The guide's preference is that the user imports Node-only modules and passes them into the SDK, and that internal code doesn't import them, statically or dynamically.